Anthropic's "A guide to the anatomy of effective commerce agents" (September 2, 2026) advises writing eval cases for requests that need two neighboring capabilities together, and grading both halves of the answer. Evals written per capability miss these failures, because each grades only its own half. The guide's example is an operator asking "if I mark this down 15%, do I have enough stock to cover the demand?" The right answer stages the markdown with a stock projection attached.